A catering company's Model Context Protocol (MCP) server asks for "name and guest count" as one line of free text, and Marcus spends his evenings fixing replies such as "Jo, about a dozen".

Form mode elicitation, in which an MCP server collects structured data through the client, addresses this. In the 2026-07-28 specification such a request MUST either specify `mode: "form"` or omit `mode`, and it must include `requestedSchema`, an object that defines the expected response in a restricted subset of JSON Schema.

```json
{
  "method": "elicitation/create",
  "params": {
    "mode": "form",
    "message": "Please provide your booking details",
    "requestedSchema": {
      "type": "object",
      "properties": {
        "name": { "type": "string" },
        "guests": { "type": "integer", "minimum": 1 }
      },
      "required": ["name", "guests"]
    }
  }
}
```

Clients can use the schema to generate an input form, validate what the user enters before sending it, and give better guidance.